Dropping `<database>_restored` is both the reset and the final step of a Kubernetes backup test in self-hosted Claude Managed Agents.

```sql
DROP DATABASE <database>_restored;
```

After a failed load, fix whatever caused the error, run this statement, then create the second database and load the backup again. After the test is complete, the database administrator runs the identical statement to remove the second database.